At least an hour must be left in your AWS session when you request Amazon Bedrock zero data retention (ZDR) for your customers from the command line, so the role you pick has to permit sessions that run beyond one hour. That role must belong to the account being set up, be able to run the commands involved, and have both `sts:GetWebIdentityToken` and `sts:TagGetWebIdentityToken`. The tool itself has a minimum version too: AWS CLI 2.42.0.